# Troubleshooting: "I expected another platform to change the ZDR or HIPAA status of Claude Managed Agents"

**Situation.** A developer learns that Claude Managed Agents with cloud sandboxes (isolated Linux containers defined by a `type: cloud` environment) isn't eligible for zero data retention (ZDR). The developer wonders whether a different platform, or using fewer parts of the feature, gives another answer.

**Check the platforms.** Managed Agents is offered in beta on the Claude API, on Claude Platform on AWS, and on Claude Models on Google Cloud (Anthropic managed). The one ZDR exception isn't defined in terms of these platforms. It is defined by hosting and by the kind of ZDR: self-hosted Managed Agents under Legacy ZDR. Self-hosted means that sandboxes run on your own infrastructure, so a cloud environment falls outside the exception.

**Check the endpoints.** Calling only part of the API doesn't sidestep the status. The data handling terms apply to `/v1/agents`, to `/v1/sessions`, and to `/v1/environments`, which cover the agent, its runs, and its sandbox configuration.

**Check HIPAA separately.** ZDR and HIPAA are two distinct items with different details. ZDR has the Legacy ZDR exception for self-hosted use. For HIPAA, Managed Agents is not eligible, and this holds for all of its sub-features, so switching from one sub-feature to another doesn't help.

**Resolution.** Treat cloud sandboxes as eligible for neither ZDR nor HIPAA. Where ZDR is the open question, find out whether the deployment is both self-hosted and under Legacy ZDR, since that combination is the only Managed Agents case that is excepted.